The legacy Admin API reports on Claude Platform, `GET /v1/organizations/usage_report/messages` and `GET /v1/organizations/cost_report`, have no earliest date. That makes them the choice for periods the beta Usage and Cost Analytics endpoints can't reach: before 2026-01-01, or more than 456 days back. Availability varies. Console organizations get both reports, Claude Models on Google Cloud (Anthropic managed) gets the usage report alone, and Claude Platform on AWS gets neither. The SDKs don't include them, so use raw HTTP.